How can a team on Claude Platform settle the question "do we have Legacy ZDR?" before it splits customer traffic across workspaces? It looks at the retention setting that a new workspace received. Legacy ZDR (ZDR is zero data retention) is a prerequisite for separating traffic by workspace, and standard data retention is what workspaces have when it's absent. That setting appears in the Claude Console on the Data retention page, whose address is platform.claude.com/data-controls/retention.